**What each user does to start using Salesforce with Claude**

Getting Salesforce working in Claude Desktop takes each user two clicks of **Add** and a browser sign-in. The first click installs the Salesforce plugin, which the user selects in the section named after the organization's marketplace. The second is next to **salesforce** under **From your organization**, and it is followed by signing in to Salesforce in the browser. Both actions start from **Plugins** in Claude Desktop.